Automatic retries in the Anthropic TypeScript SDK are on by default. The SDK repeats a failed Claude API request up to two times, which makes three attempts in all. Only certain errors qualify: connection errors, timeouts, 408 Request Timeout, 409 Conflict, 429 Too Many Requests, and server errors in the 5xx range.